Requests to the Claude API or Vertex AI have not needed the beta header `search-results-2025-06-09` since August 8, 2025. The header was the switch for a beta that opened on July 3, 2025, offering natural citations with source attribution for retrieval-augmented generation (RAG) applications. That feature, now out of beta on both platforms, is search result content blocks.